Marcus, an HR generalist at a construction company, has two complaints about his first draft from Claude Cowork. It doesn't sound like the short, direct reviews his site supervisors respect, and he can't tell which parts deserve his limited checking time.

Each complaint has a matching practice. For style, he finds an example he likes, such as a well-written past review, and drops it into the working folder that Claude has access to. Claude then matches its structure and voice.

For checking, he adds one phrase to his prompt:

```
flag anything you're not confident about
```

The flags show Marcus where to look first when he reviews the draft. Both practices apply while he builds a `/manager-review` skill, the reusable review process his managers will run.